# How to turn off scripts in SSH and WSL previews in Claude Desktop

Administrators can stop HTML previews in the Code tab's SSH and WSL sessions from running scripts by setting `disableRemotePreviewScripts` to `true`. The Browser pane honors it from Desktop v5.1231.0, and the **Files** pane from v7.37095.0. External browsing keeps working.

1. **Pick a location.** Use server-managed settings, or a Claude Code MDM policy or managed settings file on the computer that runs Desktop. With a third-party provider, use the MDM policy or the file. The remote machine, the WSL distribution, a `policyHelper`, and Desktop's own policies aren't read for this key.
2. **If the computer already receives Claude Code managed settings,** add the key there and leave `parentSettingsBehavior` unchanged. Where several MDM policies or files exist, use the highest-ranked one.
3. **If it receives none yet,** add `"merge"` as well:

```json
{
  "disableRemotePreviewScripts": true,
  "parentSettingsBehavior": "merge"
}
```

   Desktop passes its own policy to Claude Code, which ignores that policy once managed settings exist unless `"merge"` is set. On Windows, creating a managed settings file also takes away WSL sessions until you allow them.

4. **Have users restart Desktop** and tell them what changes. Script-drawn charts and tables stay empty in the Browser pane. The file pane shows `HTML preview isn’t available here, so this file is shown as code.` Previews running scripts close if the setting arrives before the restart, with a message starting `This preview closed because scripts are turned off for previews.`

A file that a user exports and opens in a browser runs its scripts there regardless of this setting.